**Loomi Connect: What It Is and What It Can Read**

Loomi Connect is a plugin in the Claude marketplace. Its listing describes it as "Bloomreach's layer for exposing commerce intelligence, marketing, analytics, and search." Once it is connected, Claude can work with a user's Bloomreach Marketing account and Bloomreach Search account.

The plugin has one stated prerequisite: a Bloomreach account on which Loomi Connect has been enabled. Authentication happens through Bloomreach SSO (single sign-on), so the user signs in with Bloomreach, and Claude needs no separate API keys.

Claude's reach inside Bloomreach is set by the person who signed in. Loomi Connect applies that user's existing IAM (identity and access management) permissions, which means Claude can view only what the user may already view and modify only what the user may already modify. Connecting the plugin does not widen those permissions.

Within that limit, read access spans two areas. The first is Marketing and analytics objects:

- projects
- customers and events
- segmentations
- campaigns
- scenarios
- reports
- catalogs
- related configuration

The second is Search, where Claude can read merchandising, catalogs, categories, and performance data. Catalogs appear in both areas, once among the Marketing and analytics objects and once under Search. A user whose Bloomreach permissions cover only part of this material will find that Claude's view through Loomi Connect covers only that same part.